The binder-gauntlet skill in the anthropics/life-sciences repository defines a stage before the final pick of designed binders in its order of work for when time is short. First it completes A1 (re-prediction) and A2 (monomer refold) on every design still kept, including with the predictor that was held back from selection. It applies the A4 consensus rule, a rule stated before looking at results and applied uniformly. After that, the leads go through A9 (native-context checks), A6 (specificity panel) and A7 (binding-dead control mutants).